**No issue links on Bitbucket, Codeberg or Gitea**

Jonas, a student, moved his thesis software from github.com to codeberg.org. Before the move, issues that Claude mentioned in Claude Code opened with a click. Now `jonas/simulator#12` is just text, in the same terminal as before.

His new remote accounts for the change. Claude Code decides on issue reference links using the host of the repository it identifies from the git remote. For bitbucket.org, codeberg.org and gitea.com it builds no link, so `owner/repo#123` stays plain text even when written correctly in a terminal with hyperlink support. Because the remote's host decides, this also covers references to projects that live on GitHub.

Jonas has to open such issues in the browser himself. Links are built when the remote is on github.com, a GitHub Enterprise host or gitlab.com.